**Q: How do I see what rate limits one of my Claude API workspaces has?**

Call List Workspace Rate Limits, one of the Claude API's beta organization endpoints. It is a GET request that lists a workspace's rate limits:

```
GET /v1/organizations/workspaces/{workspace_id}/rate_limits
```

Put the ID of the workspace you want to inspect in place of `{workspace_id}`. Changing a limit is a separate operation called Set Workspace Rate Limits. That one is a POST to the same path with `/{rate_limit_id}` added at the end, and it sets or clears the overrides for one rate-limit group.